**Q: I re-ran a batch after it stopped partway, and some manifest rows now say `reused_existing`. My understanding is that these still compete in the trade study like any freshly built variant. Correct?**

Correct. The claude-for-manufacturing variant manifest contract says the `trade-study-report` skill scores a row with `status: reused_existing` the same way as a `generated` row. The status, available from contract version 4, means a variant document with the same name and parameter values already existed, from a partial batch or a re-run, and was measured rather than created again. The row's `document_ref` points to that existing document. The skill also has to state that the variant was reused.